Invalid JSON, or the absence of a top-level `hooks` key, can stop a Claude Code plugin's hooks from loading. Claude Code names the specific problem in its error, and correcting that named problem is the fix. Look in `claude plugin list` or the `/plugin` panel's **Errors** tab for wording such as `Hook load failed`, `Failed to load hooks from <path>`, or `Couldn't load hooks from <path>`.